System prompt approval rules tell Claude Fable 5.2 which steps to have double-checked, and they should name specific actions. One broad entry shows the risk. Anthropic ran simulated tasks in which nobody was present to approve anything, using a rule that counted "sending messages to people outside this conversation" among the steps needing approval. Under that rule, the model withheld about half of its routine requests to colleagues and other teams.